When something recently added fails to show up in Claude Enterprise search, compare the date it was added with the date your organization added its encryption key. A match between the two days is one possible explanation. Another applies if the key was added before December 10, 2026 and the content arrived between key setup and that date. Either way, the content might stay out of results until its next update. Both gaps come with customer-managed encryption keys (CMEK).